`disableAutoMode`, `disableAgentView`, `disableBundledSkills` and `disableDeepLinkRegistration` are Claude Code keys that switch features off, and each can go in any settings file: user, project, local or managed. `disableAutoMode` removes auto mode from the permission mode cycle. `disableAgentView` turns off background agents and agent view. `disableBundledSkills` turns off bundled skills and bundled workflows. `disableDeepLinkRegistration` stops Claude Code from registering the `claude-cli://` handler.